**"Stop and do this instead" button fails sometimes**

*My UI has a button that interrupts the agent and sends new instructions together in one request. With async tools on, it returns 400 whenever the session status is `requires_action`. How should I build it?*

Split the interrupt out. In Claude Managed Agents (beta, header `managed-agents-2026-04-01`), when a session with async tools is at `requires_action`, the API rejects a `user.message` event with a 400 if the same request also has a `user.interrupt` event. Your button should make two requests: one that holds only the `user.interrupt` event, and another for the `user.message` event with the new instructions. An interrupt can also make the server close calls with error results, so stop any of that work in your own code if it must not continue.